The Plugin object returned by Create Plugin (`POST /v1/organizations/plugins`, Claude Plugins API, Claude Enterprise only) has `type` set to `plugin`, an `id`, and a `components` array listing what the served version contains. The array is null when not enumerated. Each component's `type` is `agent`, `cli`, `command`, `hook`, `mcp_server` or `skill`. Its `name` is the skill's, command's or agent's name, the MCP server's key in the manifest, the event a hook runs on, or the CLI's executable. Its `description` is always null for MCP servers, hooks and CLIs.